Company records, property titles, bankruptcy checks and security interests are among the things that can be searched through Claude with one of the plugins in the Claude marketplace. These searches run in real time, and they go across official government registries and regulated registries. The plugin that carries them out is InfoTrack, which is listed for Australian legal, property and compliance searches.